**Q: I need a backend service to authenticate to an MCP server machine-to-machine, and our IT team also wants central control over access. Does MCP have anything official for either?**

Yes, both needs are covered by official Model Context Protocol (MCP) extensions in the `modelcontextprotocol/ext-auth` repository, which holds supplementary authorization mechanisms beyond the core specification.

- **OAuth Client Credentials** provides the OAuth 2.0 client credentials flow for machine-to-machine authentication. Its identifier is `io.modelcontextprotocol/oauth-client-credentials`. This one fits your backend service.
- **Enterprise-Managed Authorization** is a framework for enterprise environments that require centralized access control, which matches your IT team's request.

Both are at the Stable stage, meaning their behavior is fixed within a protocol revision. Like all MCP extensions, they are optional additions and not part of the core protocol.